# Size limits set in TypeScript Claude Agent SDK 0.3.295 and 0.3.296

Two consecutive releases of the TypeScript Claude Agent SDK changed many numeric limits. Most concern MCP (Model Context Protocol) tools and `tool_use_result`, the structured result of a tool call.

| What is measured | Limit | Effect | Version |
|---|---|---|---|
| MCP tool descriptions sent up front, and MCP server instructions | 4,096 characters (was 2,048) | Default limit | 0.3.296 |
| MCP tool descriptions loaded through tool search | 16,384 characters (was 2,048) | Cut at the limit | 0.3.295 |
| An MCP result's `_meta` | 1,048,576 JSON characters | Left off when over, except for SDK-server tools | 0.3.295 |
| Text blocks' `_meta`, in total | 65,536 | Left off when over | 0.3.295 |
| Text kept from a long MCP result that was saved to a file, or cut because it could not be | 500,000 characters | The rest is dropped, with a note of how much | 0.3.295 |
| `structuredContent` or `_meta` of an MCP Apps tool | 8,388,608 JSON characters | Left off when over | 0.3.295 |
| `updatedPermissions` in a permission answer | 4,096 updates, rules and directories | Counts as a denial when over | 0.3.295 |
| `pasted_content` on a user message | 1,000 entries and blocks in all | Ignored when over | 0.3.295 |

Both description limits covered in-process SDK servers too.

Restarts got matching treatment in 0.3.296. A permission answer arriving after a restart was parsed like a live one, so more than 4,096 entries meant denial and a malformed list was ignored entirely.

On account usage limits, 0.3.295 added `overageEnabled` to `SDKRateLimitInfo`. On usage-limit warnings it says whether extra usage is turned on for the account.